**Q: I'm designing a settings dropdown for tool behavior in our Claude wrapper. Which modes exist, and can any of them fail?**

Map your dropdown to the Messages API parameter `tool_choice`, which has four types:

- `auto`, the default: Claude determines whether a tool gets called.
- `none`: tool calls are prevented.
- `any`: a call is forced, to one of the tools provided.
- `tool`: a call is forced, to the single tool you name.

The last two can fail. Models that don't accept forced calls, Claude Opus 5.6 and Claude Sonnet 5.6 among them, answer `any` or `tool` with a 400 error. Forcing is also unavailable on every model when the request uses manual extended thinking (`thinking: {"type": "enabled"}`). Gray out those two options in either situation.